**I just joined a QA team that keeps everything in Qase, and a colleague told me the Qase plugin for Claude only deals with test cases. We also work a lot with milestones and environments. Is she right that those are left out?**

She is mistaken, going by the plugin's listing on the Claude marketplace. The listing for the Qase Test Management plugin names six kinds of things that users can manage in the Qase Test Management Platform, and test cases are only the first. Its wording is: "Manage test cases, runs, plans, suites, environments, and milestones." Both of the items your team cares about, environments and milestones, appear there, alongside runs, plans and suites.